**Can I fill in a bundled MCP server's settings from the command line when installing a Claude Code plugin, or is it menu-only?**

Both routes exist. The settings are those that an MCPB bundle, a packaged MCP server, declares in its manifest's `user_config` block.

From the shell, add this option to `claude plugin install`:

```text
--config <server>.<key>=<value>
```

Two limits apply. It requires Claude Code v2.1.285 or later, and it works only when the bundle is packaged inside the plugin, so it doesn't cover a bundle the plugin references by `https://` URL.

The interactive route is for a plugin from a marketplace: run `/plugin`, select the plugin on the **Installed** tab, and choose **Configure**. A bundled server won't start while a required setting has no saved value.